**Which tools does the Finaloop plugin for Claude expose?**

Nine tools appear on Finaloop's Claude marketplace listing, in this order:

- `get_fdql_syntax`
- `list_datasets`
- `get_dataset_schema`
- `list_my_companies`
- `execute_query`
- `get_distinct_values`
- `get_sample_rows`
- `open_transactions_requiring_input`
- `open_integration_connection`

Four of the names begin with `get_`, two with `list_` and two with `open_`, while `execute_query` is the only one that begins with `execute_`. Finaloop is the plugin that bills itself as "Your business financial brain" and says it lets users run their business from a Claude conversation.